Finding what you need at Brex no longer depends on knowledge held in some staff engineer's head, according to Sumeet Marwaha, the company's Head of Data & Analytics; he said it lives in the codebase, where everyone can reach it. Anthropic's October 30, 2025 article ties this observation to a standard Brex practice for using Claude Code, its agentic coding solution, and the practice is named "Start with Discovery."